Testing date handling in his app, a backend developer named Kwame turned off the setting that shares his time zone with Claude. Later Claude gave the right local zone anyway, and he is about to file a bug.

Two limits of the **Location metadata** switch in Claude Desktop on third-party platforms (3P) explain it. The switch is in **Settings > Privacy** in version 20.10192.0 or later. With it off, the app doesn't tell Claude the time zone, except in Code sessions on an SSH host that the user started before the change. Also, in a task or a Code session on the user's computer, Claude can still find out the time zone from that computer's clock.

Kwame checks which case applies. If he was in an older SSH session, he starts a new one. If the work ran on his laptop, the clock was available to Claude.